**Blocked connection or wrong inputs: two fixable verification failures**

Hold off on installing or running any Claude Enterprise MCP tunnel chart or image until it passes verification with cosign. A cosign older than version 3, an address other than the public one on `us-docker.pkg.dev`, and a digest that differs from the MCP tunnel releases list are the things to correct before retrying when the error is `no signatures found`. Allowing access to `tuf-repo-cdn.sigstore.dev`, or switching to a different machine for the check, is the remedy for the other error, `tuf refresh failed`.